An IT administrator at a healthcare organization has approval to try an AI teammate in the company's chat and needs a first step that stays small. For Claude Tag, the beta product that brings Claude into Slack, Anthropic's September 14, 2026 article gives this sequence:

1. Review the Claude Tag best practices for healthcare organizations.
2. Start with one channel, turning Claude Tag on for an alert or support-engineering channel.
3. Connect GitHub.
4. Let the team work with it for two weeks before widening the allowlist, the set of approved channels.

The same article warns that Claude Tag isn't yet covered by Anthropic's Business Associate Agreement; healthcare organizations use it in channels and with connectors that never touch protected health information (PHI).